**Our customer-success team lives in Slack, but everything about our accounts is in the CRM. Is there a Claude product that brings that information into the conversation?**

Claude Tag covers this. With a CRM connected to the Slack channel, Claude Tag pulls account and deal state into the place where a sales or customer-success team is already talking about those customers. You can get answers about an account right in the thread, a pre-call brief before a meeting, or a pipeline digest scheduled to post every week. The channel needs a Go-to-market connection, such as Salesforce, HubSpot or Gong, for Claude to reach the records. Once that is in place, each request is a Slack message that mentions `@Claude`.